**How to handle context overflow in a service that calls several Claude model generations**

A backend that routes Claude API requests to both older and newer models meets more than one overflow behavior. The context window holds the input plus the output Claude generates, so two quantities matter: input tokens alone, and input tokens plus `max_tokens`.

1. **Estimate first.** Run the messages through the token counting API before sending them to Claude. The estimate shows which of the cases below to expect.

2. **Catch oversized input for all models.** When the input on its own is larger than the model's window, the API answers with status 400 and an `invalid_request_error` ("prompt is too long"). The model generation makes no difference here.

3. **Read the stop reason on Claude 4.5 models and newer.** These models accept a request in which the input fits but input plus `max_tokens` does not. Acceptance does not guarantee a finished answer. Should generation hit the window limit, it halts and the response reports:

   ```
   stop_reason: "model_context_window_exceeded"
   ```

4. **Decide what earlier models should do.** By default, a model that predates Claude 4.5 refuses the same request with a validation error. To have it stop with `model_context_window_exceeded` instead, opt in with this beta header:

   ```
   model-context-window-exceeded-2025-08-26
   ```

| Condition | Claude 4.5 and newer | Earlier models |
|---|---|---|
| Input alone exceeds the window | 400 "prompt is too long" | 400 "prompt is too long" |
| Input plus `max_tokens` exceeds the window | Accepted; stops if the limit is reached | Validation error, unless the beta header is used |

With the header set on earlier models, the service can check for one stop reason across both generations.